Suppose you launch Claude Code with `--dangerously-skip-permissions` and the session opens in some other permission mode, perhaps the one your `permissions.defaultMode` setting names. One cause is a settings file that has turned off `bypassPermissions`, the mode the flag asks for. The key responsible is `permissions.disableBypassPermissionsMode`: for as long as it is set, Claude Code disregards the flag. It can sit in any settings file, and organizations typically place it in managed settings.